**Pre-approving a Claude Code file tool outside the working directories**

To let a file tool act without manual approval on paths beyond Claude Code's working directories, put the bare tool name in an allow rule, one per tool wanted. Reads from network paths and writes to protected paths are among the calls this still doesn't pre-approve. The wildcard forms `NotebookEdit(*)`, `Write(*)`, and `Edit(*)` stop at the working directories, though that limit is absent before v2.1.317 and Anthropic can turn it off in later versions.

```json
{
  "permissions": {
    "allow": ["Edit", "Read"]
  }
}
```